`after_id` and its counterpart `before_id` choose a page direction in Anthropic's Compliance API, not a time direction. Time direction comes from the sort order of the endpoint being called. The Activity Feed lists activities newest first, so `after_id` leads to older activities. Chats and chat messages take the same two cursor parameters, but those endpoints sort oldest first.